**`advisor_tool_result`: location and readability**

`advisor_tool_result` is the block that holds the advice in a Messages API response using Claude's advisor tool (beta). It sits in the response's `content`, spelled `Content` in the C# and Go SDKs. Whether your application can read it depends on the advisor model. `claude-opus-5-6` returns encrypted advice, readable by the executor (the model doing the task) but not by your code. Choosing `claude-opus-4-8` as the advisor gives advice you can read.